**The "Credential kind" dropdown doesn't use the same words as the auth options I was comparing. Which one is which?**

In the **Vertex AI credentials** card of Claude Desktop on 3P, which connects the app to Google Cloud's Agent Platform (formerly Vertex AI), each **Credential kind** corresponds to one authentication approach:

- **Cloud vendor profile** is for a service-account key file.
- **Interactive sign-in** is for in-app Google sign-in, where users sign in with a Google account.
- **Workforce Identity** is for in-app Workforce Identity sign-in, where users sign in with a corporate identity from a third-party identity provider.
- **Helper script** is for a credential helper, an executable that prints a bearer token for the app to send.

The least obvious label is the first: a service-account key goes under **Cloud vendor profile**.